**An advisor left on the previous version**

A request names `claude-fable-5-2` as the executor but still asks Claude Mythos 5.1 for advice. The API answers with a 400 `invalid_request_error`, and it would do so for Claude Fable 5.1 or any other model outside the 5.2 pair. A `claude-mythos-5-2` executor is held to the same limit. Setting the advising model to `claude-fable-5-2` or `claude-mythos-5-2` gives a valid pairing. The rule comes from the advisor tool, currently in beta, whose advisor can't be less capable than the executor it serves.